**What actually goes inside a Managed Agents deployment?**

*I'm new to Claude Managed Agents and a bit lost. Is a "deployment" just a timer pointing at an agent, or does it hold more than that?*

It holds more than a timer. In the Managed Agents beta, a deployment packages everything a session needs in order to run: the agent, the environment, and optionally files, GitHub repositories, memory stores and vaults. On top of that session setup it adds two things. The `schedule` says when runs happen, and the `initial_events` are the events that kick off each run. When the schedule fires, a session is created from that bundle and started with those events.